Fatima, a network engineer at a manufacturer, sees "IP validation failed" in the logs whenever Claude tries to reach a newly added parts server.

The message comes from the MCP Gateway in MCP Tunnels (private beta), which checks upstream addresses to help prevent server-side request forgery (SSRF). The field `upstream.allowed_ips` lists the CIDR ranges the gateway may connect to and defaults to the RFC 1918 private ranges. Her server resolved to an address outside the allowed ranges. She checks it with `dig +short` on the hostname and, if the address is legitimate, adds a range covering it, using the smallest one that fits. The field looks like this:

```yaml
upstream:
  allowed_ips:
    - 10.0.0.0/8
```

A second field, `upstream.disable_ip_validation`, defaults to `false`. Turning it on disables IP validation entirely, not just for one server.